**Someone told me HIPAA only changes how data is handled and leaves every claude.ai feature available. Does that hold for MCP tunnels?**

No. MCP tunnels in claude.ai, which let a Claude Enterprise organization add a private Model Context Protocol (MCP) server as a custom connector, aren't available under the HIPAA configuration. Being on the Enterprise plan doesn't change that.

HIPAA is one example of a wider rule: some compliance configurations rule out tunnels, so an organization that isn't on HIPAA shouldn't assume its own configuration qualifies. An eligible Enterprise organization still has to request access from its Anthropic account team, because Anthropic enables tunnels one organization at a time and no member can switch them on in claude.ai.